**Q: On a pull request, what does the Claude Security Action compare my changes against? And what if the diff is empty?**

The Claude Security plugin's ci-review skill follows the plugin's scan-changes recipe and treats the pull request as a branch's changes. The base depends on the probe file, `.git/claude-security-probe.json`. When its `pull_request.merge_base` is a sha, the scan uses `--base <merge_base>`. When the probe gives none, the recipe's default base order applies.

An empty range ends the run: if no files changed, the skill says so in one line and stops. There is also an ordering rule, which is that no later step of the skill starts until the recipe's redactor has finished.